**Why waiting for a result event isn't enough with Managed Agents subagents**

A client that treats a call as closed only after seeing its result can keep a subagent's call pending by mistake. Claude Managed Agents may close such a call on the server while the session stream reports nothing beyond the status of the subagent's thread. The Python reference loop (Python 3.11+, `anthropic` 2.19.0+) therefore removes all calls sharing that `session_thread_id` when the thread terminates or goes idle, and keeps them if the idle stop reason is `requires_action`. The events to watch are `session.thread_status_terminated` and `session.thread_status_idle`.

```python
if call.session_thread_id == thread_id:
    del calls[call.id]
```